**Branching on the type of a `JsonValue` in the Anthropic Java SDK**

*I have a `JsonValue` from a Claude API response and don't know its type. How do I switch on it?*

Use a visitor. `JsonValue` represents an arbitrary JSON value, and its `accept()` method takes a `JsonValue.Visitor` whose methods each handle one case:

```java
import com.anthropic.core.JsonValue;

String result = jsonValue.accept(new JsonValue.Visitor<>() {
    @Override
    public String visitNull() {
        return "It's null!";
    }

    @Override
    public String visitBoolean(boolean value) {
        return "It's a boolean!";
    }

    @Override
    public String visitNumber(Number value) {
        return "It's a number!";
    }
});
```

You can also override `visitMissing`, `visitString`, `visitArray` and `visitObject`. Every method that you leave unimplemented delegates to `visitDefault`, which throws by default. The visitor above therefore throws when it receives a string. Override `visitDefault` to supply your own fallback behavior.